**I heard Claude Managed Agents mainly saved Asana from doing generic groundwork on its agents. Is that accurate?**

That matches what Asana said. Arnab Bose, the company's Chief Product Officer, told Anthropic that "Claude Managed Agents removed a lot of the undifferentiated heavy lifting for AI Teammates." Asana AI Teammates are agents that work within Asana, and they launched on Claude Opus 4.6 and Claude Managed Agents. Bose described the benefit in terms of where his product team could put its attention. With that heavy lifting taken away, the team stayed focused on what he said only Asana can build, namely enterprise-grade integration with the way teams actually work in Asana.